Lukka Prediction Markets Data MCP lists 12 tools in the Claude marketplace. Eleven share the prefix `prediction-markets___`, and one, `x_amz_bedrock_agentcore_search`, does not.

```
prediction-markets___GetExchanges
prediction-markets___GetMarketNews
prediction-markets___GetMarketOverview
prediction-markets___GetMarketRecap
prediction-markets___GetOpenInterest
prediction-markets___GetPMCSstats
prediction-markets___GetPredictionMarketTotalVolume
prediction-markets___GetPredictionMarkets
prediction-markets___GetPredictionMarketsTaxonomy
prediction-markets___GetPriceHistory
prediction-markets___GetSimilarMarkets
x_amz_bedrock_agentcore_search
```

The connector behind these tools brings prediction market intelligence to Claude from venues including Kalshi and Polymarket, with read-only access.